Most turns in a home-renovation planning chat are small talk about paint colors, but occasionally a user asks for a full materials estimate. The developer's workaround is to rewrite the request's overall effort setting for those turns, and he has seen cache reads fall each time.

On the Claude Messages API, effort comes in two forms with different consequences for prompt caching. The top-level setting shapes the rendered prompt, so changing it mid-conversation can invalidate all or part of the cache. The per-message form keeps the cache, which suits the occasional estimate. One condition applies: it does so only on the models and `thinking` settings that accept the per-message form. Before adopting it, the developer should confirm that his model and `thinking` configuration qualify, then check that `cache_read_input_tokens` stays nonzero on the turns where effort changes.